**Reviewing a change that drops the thinking budget**

A reviewer looking at Claude API code that retires a fixed thinking budget on Claude Sonnet 4.6 can ask six questions. Is `budget_tokens` gone, with `thinking.type` now `"adaptive"`? Did evaluations determine `output_config.effort`? Has the `interleaved-thinking-2025-05-14` beta been deleted? Does the parser go by block type and cope with a missing thinking block? If thinking text is shown, is `display` set? Can `max_tokens` hold both the thinking and the answer? Together these make up the full checklist for migrating from extended thinking to adaptive thinking.